Analysts at a commercial property firm read eighty-page leases just to find a handful of dates and obligations. Marcus, who builds the firm's internal tools, has tried text searches for words like "renewal", but the results still leave people reading page after page.

What he needs is legal summarization, a common use case on Claude Platform. Claude can summarize legal documents in order to extract key information and expedite research. Both goals match the firm's problem: the analysts want the important points pulled out, and they want to get through the stack sooner. Marcus would build a tool in which Claude summarizes each lease and draws out the key information for the analysts. Anthropic's legal summarization guide is the in-depth production guide on this subject, and it is the one to follow when building the tool.